**Q: Someone told me that Claude Code won't run on Windows unless Git is installed first. True? I use WSL on one machine and plain Windows on another.**

That overstates it: Git for Windows is recommended on native Windows, not required. Installing it lets Claude Code use the Bash tool. If Git for Windows is missing, Claude Code uses PowerShell as its shell tool instead.

For your two machines, the advice differs. On the plain Windows machine, install Git for Windows from https://git-scm.com/downloads/win if you want Claude Code to have the Bash tool. On the machine where Claude Code runs under WSL you can skip it, since WSL setups do not need Git for Windows.